Sorting the batch price table for Claude by cost puts two models at the top, both at $7.50 per million input tokens and $37.50 per million output tokens. Each is retired, although retired models may still be available on other cloud platforms. One, Claude Opus 4, is excepted on Claude Models on Google Cloud (Google managed). The other, excepted on that platform and also on Bedrock, is Claude Opus 4.1. No other Message Batches API rate is higher.